**Methods declared by the `AuthServiceEventListener` template**

`AuthServiceEventListener`, the template class in the Zoom plugin's Windows Meeting SDK guide (`anthropics/knowledge-work-plugins`), declares all 6 required methods of `IAuthServiceEvent`, each marked `override`. The last one, `onNotificationServiceStatus`, is wrapped in `#if defined(WIN32)` and `#endif`, and the same wrapper surrounds its definition in the .cpp file.

```cpp
    void onAuthenticationReturn(AuthResult ret) override;
    void onLoginReturnWithReason(LOGINSTATUS ret, IAccountInfo* info, LoginFailReason reason) override;
    void onLogout() override;
    void onZoomIdentityExpired() override;
    void onZoomAuthIdentityExpired() override;
#if defined(WIN32)
    void onNotificationServiceStatus(SDKNotificationServiceStatus status, SDKNotificationServiceError error) override;
#endif
```